`.mcp.json` in a repository declares MCP servers, and a Claude Code cloud session loads them because the file is part of the clone. Claude Code finds the file from the session's working directory. The servers load if the session started with one repository and none was added since. Claude Tag sessions are an exception, and so are the sessions that load less repository configuration: cloud threads in a project, PR Steward sessions and Approvals classifier runs.